**Restoring or reusing a `name` in `managedMcpServers`**

An entry's `name` in `managedMcpServers`, the list of org-pushed MCP servers in Claude Desktop on 3P (third-party), can be changed back after a rename. Giving the entry its old name again restores users' choices and their tool permissions. The same behavior makes recycling names unsafe: an old name should not be given to a different server, because that server can inherit the choices users made for the earlier one.